**Letting operators stop a batch but not erase it**

*Can I give our support rotation a way to see message batches on Claude Platform on AWS and halt a bad one, while keeping removal off limits?*

Yes, because stopping and removing are separate AWS IAM actions in the `aws-external-anthropic` namespace. Grant `ListBatchInferences`, which authorizes `GET /v1/messages/batches`, so that they can find the batch. Grant `CancelBatchInference`, which authorizes `POST /v1/messages/batches/{id}/cancel`, so that they can stop it. Leave out `DeleteBatchInference`, the action behind `DELETE /v1/messages/batches/{id}`.

Opening a single batch with `GET /v1/messages/batches/{id}` takes `GetBatchInference`. Before adding it, keep in mind that the same action also authorizes downloading the batch's results from `GET /v1/messages/batches/{id}/results`.